**Auditing prompts written for older models in Claude Code**

Prompts and tool descriptions can contain patterns that were written with older models in mind. A developer who wants them audited for such patterns can use the `claude-api` skill in Claude Code. On August 4, 2026, Claude Code 2.1.221 gave that skill a subcommand for the job, named `prompt-audit`.